**Can I run my Linear workspace from Claude just by typing what I want?**

That is what the Linear connector is for. It appears in the Claude marketplace on claude.com under the name Linear, described as a way to "Manage issues, projects & team workflows in Linear." The listing carries an "Add to Claude" option for adding it. With the connector, the way you work with Linear's issues, projects and team workflows is natural language: you describe the task in ordinary words. The listing also names the tools the connector supplies, such as `create_issue` and `list_projects`.